An engineer enabled Enterprise Frontier Safeguards (EFS) programmatically instead of through the Claude Console, and now wants one user profile to cover the whole application on Claude Platform. No profile has been approved so far. The engineer's next tasks are to create an `application` user profile and to seek EFS approval for it. Anyone who switched EFS on with the Admin API is in this position, and so is anyone whom the Console didn't ask about end users.